**A coworker told me that signing in to plugins with a Claude account is only for paid plans. I'm on Free, so am I out of luck? And what does the sign-in actually cover?**

Your coworker is mistaken. When Anthropic announced the feature in the Claude changelog on December 16, 2026, it listed five plans on which signing in with Claude is in beta: Free, Pro, Max, Ultra, and Team. Free is on that list, so you can use your Claude account to sign up for or sign in to supported plugins. As for scope, Anthropic states that signing in with Claude is "for account creation and login only." Creating the account and logging in are its two purposes.